**Where the first eval dollars go: a spending order for a Claude cost search**

An eval-driven search for a cheaper Claude API configuration costs money to run, so the early work is ordered to get the most information from each run.

| Stage | Eval runs | What it yields |
|---|---|---|
| Rate-card arithmetic | None | Configurations excluded on paper |
| Baseline repeats | Reruns of the unchanged config | The noise bar and the round-0 diagnostic |
| Rebuild control | Only for generated artifacts | Build variance |
| Round proposal | None until predictions are written | Intervals and falsifiers |

**Arithmetic comes before spending.** Working through the rate card can remove entire configurations without one eval run.

**Baseline repeats are used twice.** Their spread sets the noise bar, the numeric answer to how large a delta has to be before it is believed, and that number must exist before round 1. The same transcripts supply output-token share and turns per task. Those two measures form the round-0 diagnostic for Step 2, the model×effort walk, in which combinations of model and effort level are compared.

**The rebuild control is conditional.** A fixed prompt does not need it. A built index or wiki does, because it is a stochastic generation. Rebuild it with no change and measure the variance between builds before passing judgment on an edit.

**Predictions gate each round.** The optimizer, whoever or whatever proposes the changes, writes its forecast before measuring. Each cell (one configuration to be tested) gets a point estimate and an 80% interval, and both score and cost are covered. The proposal also names falsifiers in the form "if X happens, the lever is dead; say so", which settles the stopping condition before the results arrive.